Midway through a streamed reply, the first model behind a calendar scheduling assistant emitted a call to the app's booking tool, then declined, and another model finished the turn. The developer wasn't sure whether that early call still needed an answer.

It doesn't. Under server-side fallback (beta `server-side-fallback-2026-07-01`, on the Claude API and Claude Models on Google Cloud (Anthropic managed)), the API retries a refusal on another model and marks the handover with a `fallback` block. When sending the assistant turn back, leave out any `tool_use` block before the last `fallback` block and send no `tool_result` for it. A `server_tool_use` block in that position stays together with its result, and is dropped when it has none.

This Python removes the client calls from a turn that has a `fallback` block:

```python
last = max(i for i, b in enumerate(content) if b["type"] == "fallback")
kept = [b for i, b in enumerate(content)
        if not (i < last and b["type"] == "tool_use")]
```